**Five new hires start Monday. We pay for self-serve Claude Enterprise by ACH, so do their seats wait until the transfer clears?**

They don't wait. When an organization on ACH bank transfer raises its seat count on a self-serve Claude Enterprise plan, Anthropic generates an invoice for the additional seats, and those seats can be used right away. The assumption is understandable, since other ACH purchases do lag. Initial plan activation waits for Anthropic to receive payment, which can take up to five business days, and usage credits bought by ACH appear only after the payment settles. Added seats are the case where access comes immediately.